**From four environment variables to a federated Python client**

Suppose an ECS task holds its federation rule, organization, service account and workspace IDs in `ANTHROPIC_*` environment variables and needs to call `claude-opus-5-6`. The Anthropic Python SDK combines those IDs with a function that fetches an AWS STS token, and the message request itself is written normally. The class that does this for Workload Identity Federation is imported from `anthropic` as `WorkloadIdentityCredentials`.

```python
import os

import anthropic
import boto3
from anthropic import WorkloadIdentityCredentials


def get_sts_web_identity_token() -> str:
    sts = boto3.client("sts", region_name="us-east-1")
    resp = sts.get_web_identity_token(
        Audience=["https://api.anthropic.com"],
        SigningAlgorithm="RS256",
        DurationSeconds=300,
    )
    return resp["WebIdentityToken"]


client = anthropic.Anthropic(
    credentials=WorkloadIdentityCredentials(
        identity_token_provider=get_sts_web_identity_token,
        federation_rule_id=os.environ["ANTHROPIC_FEDERATION_RULE_ID"],
        organization_id=os.environ["ANTHROPIC_ORGANIZATION_ID"],
        service_account_id=os.environ["ANTHROPIC_SERVICE_ACCOUNT_ID"],
        workspace_id=os.environ.get("ANTHROPIC_WORKSPACE_ID"),
    ),
)

message = client.messages.create(
    model="claude-opus-5-6",
    max_tokens=1024,
    messages=[{"role": "user", "content": "Hello from ECS"}],
)
print(next(block.text for block in message.content if block.type == "text"))
```